**Users think our coding assistant crashed during long test runs. What's going on?**

*Someone types "which branch is this?" mid-run and gets a spinner for minutes.*

Nothing crashed. With ordinary tool results on the Claude Messages API, the conversation stops until the test tool returns, so Claude can neither reply nor do other work. It gets no results at all during that time, including those of quicker tools that it called alongside the tests. Async tools solve this case. Your application answers the test call right away with a `tool_result` block marked `status: "running"`, and a supported model such as Claude Sonnet 5.5 can then answer the branch question. You send the test output in another `tool_result` block when the run ends.